**The Webhooks page in the Claude Console**

The Webhooks page (platform.claude.com/settings/webhooks) in the Claude Console is an alternative to the Admin API for some organization webhook endpoints (Claude API, beta). On its **Organization** tab, a user with the `admin` organization role can manage endpoints for encryption key events and customer-owned storage events. The page displays an endpoint's signing secret once, at the moment you create the endpoint or replace the secret.